`"inline_agents": {"type": "disabled"}` is a setting inside the `multiagent_20261001` configuration of Claude Managed Agents (beta). It appears separately under `subagents` and under `workflows`. When both are disabled, the coordinator (the agent that delegates) can use only the agents named in `predefined_agents`, and no inline agents. The Python fragment below is an argument to `client.beta.agents.create`, where `reviewer` is an existing agent.

```python
multiagent={"type": "multiagent_20261001",  # only the listed agents, no inline ones
            "subagents": {"type": "enabled", "predefined_agents": [reviewer.id],
                          "inline_agents": {"type": "disabled"}},
            "workflows": {"type": "enabled", "predefined_agents": [reviewer.id],
                          "inline_agents": {"type": "disabled"}}}
```